Telegram refuses any message longer than 4096 characters, so the Telegram plugin for Claude Code breaks long replies into chunks. Two decisions shape the result. One is the size at which splitting begins, which the plugin's example `access.json` sets to 4096. The other is where the cut falls: exactly at the limit with `length`, or preferably between paragraphs with `newline`. The size is stored as `textChunkLimit` and the cutting strategy as `chunkMode`.

```jsonc
// Split threshold. Telegram rejects > 4096.
"textChunkLimit": 4096,

// length = cut at limit. newline = prefer paragraph boundaries.
"chunkMode": "newline"
```